The alts-brief skill in Anthropic's Claude for Financial Advisors plugin applies its usual rules to an export that the advisor hands over. The export follows the same four-case order for choosing among figures, the same test for whether two positions are one fund, and the same as-of date comparison as data read live from a platform. Its figures are labeled as that platform's export, for example "per the Addepar export", and not as a read. The platform's entry in the brief's Sources list still gives what its read returned.